**Design note: choosing what a GitHub Actions federation rule pins**

Under Workload Identity Federation (WIF), a federation rule determines which GitHub Actions runs may exchange their OIDC token for a Claude API access token. Its `match` block tests `subject_prefix` against the token's `sub` claim and tests individual values listed under `claims`. Four pins narrow it.

| Pin | Setting | Effect |
|---|---|---|
| Repository | `subject_prefix: "repo:your-org/your-repo:*"` | Sibling repositories in the organization fail to match. |
| Protected branch | `"ref": "refs/heads/main"` (or the release branch) under `claims` | Runs for pull requests and feature branches are excluded. |
| Owner | `"repository_owner": "your-org"` under `claims` | The owner is checked explicitly, as a second layer of defense should `sub` parsing hit an edge case. |
| Deployment environment | `subject_prefix: "repo:your-org/your-repo:environment:production"` | The rule targets deploy jobs in that environment. |

The environment pin has a GitHub-side half: configure required reviewers on that environment so that it is gated.

Pick the prefix with the shape of `sub` in mind. Its final segment is `ref:...` for branch pushes, `environment:...` for environment-gated deployments and `pull_request` for pull-request runs. A prefix written for one shape will not fit another: a rule expecting `repo:your-org/your-repo:ref:refs/heads/main` does not match a deployment whose subject ends in `environment:production`. Such a mismatch is the most frequent GitHub Actions-side reason for a failed exchange, and the Claude Console's authentication history records it as `match_subject_prefix`.